**Telling customers apart with one EFS user profile**

*I've built multi-customer systems for years, so this jumped out at me. If every request carries the same Enterprise Frontier Safeguards user profile ID, how do I later work out which customer a given message belonged to?*

You keep that mapping yourself. A user profile that covers your whole application for Enterprise Frontier Safeguards (EFS) on Claude Platform doesn't distinguish one customer from another, and the value in the `anthropic-user-profile-id` header is identical across them. Log whatever ID you use for the customer alongside each message ID. With those pairs recorded, you can look up a message ID and find the customer it relates to.